Late in a run, a doctoral advisor sees that the step meant to write up the proof has asked two more questions. She wonders whether the write-up has been postponed until the answers arrive.

It has not. In the draft step of the math-proof plugin's `siege` skill for Claude Code, the judge sub-agent may write extra queries as `DIR/extra_q{k}.md` files to settle a load-bearing point, where DIR is the run directory. The DRAFT BRIEF still says, "Write DIR/proof.md in this step regardless." If the judge does write extra queries, they are answered and the judge is invoked once more. In the same step the judge rewrites `DIR/notes.md`, its running notes, and it is told to reply in under 150 words.